**The console refuses a service that works locally**

Yuki built a token-verifying proxy that passes her local tests. When her admin tries to connect it to Claude Tag as a gateway, the dialog says **"The check didn't pass"**.

That message comes from the connection check, and it has three possible causes:

- The gateway isn't reachable from the internet over HTTPS.
- Its root route, the address with no path, doesn't answer an empty `POST` directly.
- Its subject check, which confirms a token belongs to her organization, is missing or rejects the **Control subject**.

The **Control subject** is a reserved test identity in her organization, copied from the dialog, and its token must get a 2xx answer. If Yuki accepts only an explicit list of subjects, it has to be on that list, mapped to no service. A valid token from outside the organization must get 401 or 403.